**So my cURL call to Claude works, yay, but I get a wall of JSON. How do I print just the first bit of text, without quote marks around it?**

Capture the Claude Messages API response in a shell variable, then use `jq` to select the first block whose type is `text`:

```bash
response=$(curl -s https://api.anthropic.com/v1/messages \
  -H "Content-Type: application/json" \
  -H "x-api-key: $ANTHROPIC_API_KEY" \
  -H "anthropic-version: 2026-10-21" \
  -d '{"model":"claude-opus-5-6","max_tokens":16000,"messages":[{"role":"user","content":"Hello"}]}')

echo "$response" | jq -r 'first(.content[] | select(.type == "text")).text'
```

The filter walks the `content` array, keeps text blocks, takes the first one and reads its `text` field. The `-r` flag is what strips the JSON quotes from the output.